The Code Quality group of the checklist in the Python MCP guide of Anthropic's mcp-builder skill includes two items about result size. Pagination is to be properly implemented where applicable, and filtering options are to be provided for potentially large result sets. The guide's section on code reuse adds that common operations like pagination and filtering should be shared between tools instead of duplicated in each one.